The unified HIPAA configuration on Claude Enterprise plans covers several features under the Business Associate Agreement (BAA) only once an Owner has them on. Local Claude Code sessions in the Code tab need Desktop on. Cowork (local mode) needs Cowork on, plus a BAA accepted after December 2, 2025. Unified Claude, which combines chat and Cowork, needs Chat and Cowork unified on. Claude Code cloud sessions and Remote Control each need their own setting on. Scheduled tasks in the cloud are covered when an Owner turns them on after unified Claude.